Wonda, the Claude-powered AI coach in Wondr Health's weight management program, is designed to keep human coaches at the center. Every repetitive onboarding question it takes on is meant to free a coach for the conversations that require a human, and the coaches' expertise, empathy, and clinical judgment remain the core of the program. The project team said: "The hybrid model was the design principle from day one: AI handles scale, humans handle depth."